Learners who want to keep their Anthropic course history or certificate PDFs have a deadline in early December. They should import their history into Claude Academy and download the PDFs before then, because that is when the old course site, anthropic.skilljar.com, shuts down. Once it has closed, signing in, seeing past history and downloading certificates on that site all stop being possible.